**The `anthropic-version` header on Get User**

`anthropic-version` is a request header accepted by Get User, the beta Claude API endpoint at `GET /v1/organizations/users/{user_id}` that retrieves an organization member by user ID. The header takes a string value and is marked optional for this endpoint. The example request in the Claude API reference includes it anyway and sets it to `2026-10-21`, passing it to curl with the `-H` flag:

```bash
-H 'anthropic-version: 2026-10-21'
```